**Isn't the rule to deliver an async result the moment it's ready?**

*That's how I built it. A crawl job that I'd marked `"running"` just completed, and the latest Claude response has `stop_reason: "pause_turn"` on an MCP connector call.*

A paused response is an exception to that habit. With async tools on the Messages API, a response paused on a server tool or MCP connector call goes back with no `user` message after it, which leaves no proper place for the crawl's late result (its second `tool_result`).

Keep the result in your application and resend the paused response. Deliver the late result after the next response that isn't paused. If the following response also stops with `pause_turn`, keep holding it.